**MRTR basic workflow for `tools/call`**

Multi Round-Trip Requests (MRTR), introduced in the MCP 2026-07-28 specification, runs as two separate requests:

1. The client sends `tools/call` with id 1.
2. The server replies with an `InputRequiredResult` holding, for example, an `ElicitRequest` and `requestState`. This terminates the initial request.
3. The client prompts the user and collects the answers.
4. The client sends `tools/call` again with id 2, adding `inputResponses` and `requestState`.
5. The server reconstitutes its state, completes execution and returns the `CallToolResult`.

`prompts/get` and `resources/read` follow the same pattern.